**Decision guide: what to keep and what to replace when adapting the Claude Code webhook channel**

The TypeScript example `webhook.ts` is a starting point for a channel, an MCP server that pushes events into a Claude Code session. It bundles a reply tool, sender gating and permission relay (forwarding tool approval prompts for a remote answer). Channels are in research preview, and Team and Enterprise organizations must explicitly enable them.

**Starting from this file alone?** Add the project setup and the `.mcp.json` entry from the basic webhook receiver walkthrough, which the file depends on.

**Choosing capabilities?** The second argument to `new Server({ name: 'webhook', version: '0.0.1' }, ...)` holds this block next to an `instructions` string:

```ts
capabilities: {
  experimental: {
    'claude/channel': {},
    'claude/channel/permission': {},
  },
  tools: {},
},
```

- `claude/channel` stays in every channel, because it makes Claude Code register the notification listener.
- `tools` stays when Claude should discover the reply tool.
- `claude/channel/permission` is the opt-in to permission relay. Keep it only when your channel authenticates senders, because anyone able to reply can approve or deny tool use in your session.

The connection is over stdio in each case: `await mcp.connect(new StdioServerTransport())`.

**Testing locally or bridging a real chat platform?** Two parts of the example exist for the local walkthrough:

| Part | Local example | Real bridge |
|---|---|---|
| Sender check | Allowlist holding the `X-Sender` header value `dev`, with 403 for other senders | Check the platform's user ID |
| Outbound messages | SSE stream on `GET /events` | POST to the chat platform |

For curl testing, leave both as written. For a real bridge, replace both and keep the sender check ahead of any verdict or chat handling.